Anthropic-managed execution is Anthropic's own programmatic tool calling, in which Claude calls tools from code. It is a managed version of sandboxed execution with an opinionated Python environment tuned for Claude, and its instructions are optimized for Claude too. Anthropic handles container management, code execution, and secure tool call communication. The approach is safe and secure by default and is enabled with a tool definition, with no infrastructure to run. It fits developers on a supported platform and model, such as the Claude API with Claude Opus 5.6, who don't need their own execution environment.